The only lawyer at a growing logistics company can review contracts well enough. His trouble is everything around the review: a subscription renewed because nobody cancelled in time, questions reached the wrong executive, and the operations director did not read his long memos.

The Commercial Legal plugin for Claude covers these three problems in addition to contract review. Its marketplace listing says that it tracks renewals and cancel-by deadlines before they are missed, which addresses the unwanted renewal. It routes escalations to the right approver, so a contract issue goes to the person who can decide it. It also translates reviews into summaries that, in the listing's words, "business stakeholders will actually read." The reviews themselves cover vendor agreements, NDAs and SaaS subscriptions, checked against a sales-side or purchasing-side playbook.